**In a resumed Claude Code session my SessionStart hook got `seconds_since_last_response` and `context_tokens`. What exactly do they measure?**

`seconds_since_last_response` is wall-clock time, in seconds, since the last response in the transcript being resumed. `context_tokens` counts the tokens that the resumed session's first request re-sends as its prompt. For a session picked up 90 minutes after its last response, the input could include these values:

```json
{
  "source": "resume",
  "seconds_since_last_response": 5400,
  "context_tokens": 182340
}
```

Both fields require Claude Code v2.1.251 or later. They arrive when `source` is `"resume"` or `"fork"` and the transcript contains at least one response from Claude.